**`helm upgrade` succeeded but the old images still run**

A successful `helm upgrade` of `cma-sandboxes`, the chart for self-hosted Claude Managed Agents sandboxes, can leave the old images running. One cause is a settings file that still pins the earlier release's two digests. Another is pushing mirrored or self-built images under the tag the cluster already runs, which triggers no restart. With a 0.1.0 dispatcher image on GKE, both cases stop the dispatcher, except when `gke.sandboxAPIVersion` is `v1alpha1`. Since the newer chart names images by its own version, swap in the newer digests, or push under the newer version before upgrading and update `image.tag` if the file sets it.